Kamal Perera builds an admin dashboard with a badge saying whether people at Anthropic review a Workspace's data, and he plans to show "off" whenever one setting says so. On Claude Platform that setting is `inference_data_privacy.human_review` in the `BetaWorkspace` object, which the beta Create Workspace endpoint (`POST /v1/organizations/workspaces`) returns only when `efs-2026-10-01` is in the `anthropic-beta` header and the feature is enabled. Its `type` is either `"disabled"` or `"enabled"`:

```json
"human_review": { "type": "disabled" }
```

The value alone does not settle the question. Anthropic's human review is off only while two conditions hold together: the setting is `disabled`, and Anthropic's approval stands. Kamal's badge is more accurate if it reports the setting's value and notes that review is off only while the approval remains in place.